A literacy charity has a signed AI use policy, and its program staff chat with Claude on the organization's account. Its two web developers, however, work in Claude Code, and the operations lead realizes that nobody knows which account they log in with.

The fix applies on both Team and Enterprise plans: developers who use Claude Code should sign in to it with the organization's Claude account. That way the AI use policy covers development work as well as chat. The operations lead asks both developers to switch to the charity's account.

A request alone depends on people remembering it. For enforcement, IT can use Claude Code managed settings to restrict logins to the organization. The sign-in is the developers' part, and the managed settings restriction is IT's part.